**Q: Does Zoom's `phone:master` scope have anything to do with emergency services or where users are located?**

It does. The scope reference in the partner-built Zoom plugin of Anthropic's knowledge-work-plugins repository associates the classic OAuth scope `phone:master`, which views and manages all sub accounts' Zoom Phone information, with several emergency and location APIs. Emergency service locations can be added, listed and fetched through Add an emergency service location, List emergency service locations and Get emergency service location details. List default emergency address users is also included. Three further APIs concern user location: List real time location for users, List detectable personal location users and List users permission for location sharing.